**Giving an operator instruction halfway through a chat**

To stop mentioning a price that was just withdrawn, a real-estate listing writer pastes "[ADMIN NOTE]" lines into the agent's chat messages. The note then counts as end-user text rather than an instruction from the application.

The Claude Messages API has mid-conversation system messages for this, on supported models such as `claude-opus-5-6`. Add an entry with `"role": "system"` to the `messages` array. Its `content` takes either form that `user` and `assistant` turns accept: a plain string or content blocks. The instruction governs the conversation from its position onward.

```json
[
  { "role": "user", "content": "Rewrite the listing for the brochure." },
  {
    "role": "system",
    "content": [
      { "type": "text", "text": "The asking price has been withdrawn. Listings no longer show a price." }
    ]
  }
]
```

A system message with content must come directly after a `user` turn (or an `assistant` turn ending in a server tool result), and must be last or be followed by an `assistant` turn. Other positions return a 400 error.